Wingify's plugin for Claude handles feature flag rules with six tools, separate from its tools for the flags themselves:

- `fe_create_feature_flag_rules_tool`
- `fe_get_feature_flag_rule_tool`
- `fe_list_feature_flag_rules_tool`
- `fe_update_feature_flag_rule_tool`
- `fe_toggle_feature_flag_rules_tool`
- `fe_delete_feature_flag_rule_tool`

The spelling varies within the group. The create, list and toggle tools use the plural `rules`, whereas the get, update and delete tools use the singular `rule`. Each name carries the `fe_` prefix.